**Claude Tag says it can't reach a host from our channel. Anthropic-hosted environment. Fix?**

Give the channel an environment that allows that host. The environment is what the channel's sessions run on, and its network access setting controls pages Claude opens with the built-in fetch tool. There is a second option when the request goes through Agent Proxy, the boundary that checks outbound traffic from Claude's sandbox, as a `curl` command can: an admin adds a domain entry for the host instead. A domain entry won't help the fetch tool, since domain entries don't apply to it. Also keep in mind that once a domain entry limits methods or paths on a named domain, the environment's network access stops applying to Agent Proxy requests for that domain.